**Model-free checks for Claude Managed Agents answers (beta)**

A model-free check is validation in the developer's own code that calls no model. One example is confirming that each quote cited in an answer appears word for word in the document it came from. For a Claude Managed Agents agent that answers one question at a time, this kind of check is fine, unlike checker subagents or extra model calls. An answer that fails the check can be sent back to the same session, a few times at most.